Before anyone acts on a computed renewal or maintenance date, it has to be confirmed with the USPTO, WIPO, the relevant registry or the IP management system of record. That disclaimer, which calls computed deadlines "reference only", is written into the header of the register that tracks IP assets for the IP Counsel plugin (`ip-legal`) in Anthropic's claude-for-legal repository on GitHub. The `/ip-legal:portfolio` skill stores this register at `~/.claude/plugins/config/claude-for-legal/ip-legal/portfolio.yaml`.